A build engineer at an accounting-software company wants the release pipeline, written in Go, to register the team's custom Claude add-on with the API automatically and then read it back by ID as a check. At present the step is a pair of hand-written HTTP requests.

The add-on is a skill, the resource at /v1/skills, and the Anthropic Go SDK (anthropic-sdk-go) manages it through `client.Skills`. `client.Skills.New` creates a skill from an `anthropic.SkillNewParams` value with POST /v1/skills. `client.Skills.Get` retrieves one using its ID string and an `anthropic.SkillGetParams` value with GET /v1/skills/{skill_id}. The two methods share a return type, `(*anthropic.Skill, error)`, which keeps his verification step simple.

```go
var params anthropic.SkillNewParams // fill in
created, err := client.Skills.New(ctx, params)

// read it back, with the ID in skillID
fetched, err := client.Skills.Get(ctx, skillID, anthropic.SkillGetParams{})
```